**Our agency wants Claude inside Word and Excel. Is that a thing in Claude for Government, and can I just switch it on?**

It exists, and it is called Claude for Microsoft 365. It is an Office add-in that opens Claude in a pane next to whatever the user is editing: an Excel workbook, a Word document, or a PowerPoint presentation. In Claude for Government the add-in is in early access, so getting it starts with a request. Contact your agency's Anthropic representative and ask for access to Claude for Microsoft 365. Making it available to users is then a job for a Microsoft 365 administrator, who deploys the add-in from the Microsoft 365 admin center.